A test engineer at a logistics company has Claude Code run a suite that prints thousands of lines, nearly all of them reports of passing checks. He only needs to learn which few tests failed, yet the whole printout lands in his conversation and he would like to stop it from piling up there.

Anthropic's webinar "Maximizing Value from Claude Code" recommends two habits for keeping context lean, where context means the material a session carries and sends as tokens. One is to quiet noisy commands, so that they produce less output in the first place. The other is to hand high-output jobs to subagents, "so only the answer comes back."

Applied to his suite, the first habit means making the test command print less. The second means giving the full run to a subagent, so that the main session receives the list of failures without the long log behind it.